**Decision guide: where will a Claude Academy item open?**

When Claude presents material through the Claude Academy connector, which links Claude to Anthropic's learning site, the item may appear inside the app or outside it. The `show_content` tool displays one item, and it does so as a card where the app supports cards. A card is an interactive view that is read in place. Three questions settle what to expect.

**1. Does the app support cards?**
- If it does, the item appears as a card, with its images included.
- If it doesn't, the app gets the item's text and a link.

**2. What kind of item is it?**
- A lesson picked from a course's card usually opens right there.
- Videos, quizzes, quick checks, and members-only lessons open outside the card.
- Exercises depend on the third question.

**3. Which software is running the card?**
- Recent versions of the Claude desktop app run most exercises in the card.
- Recent versions of Chrome on a computer do the same.

The word "most" matters in both cases, because not every exercise is covered even on those recent versions.

**After typing in an exercise.** The input isn't saved, and the card sends it neither to the connector nor to Claude. A learner should therefore not expect the card to have passed an exercise answer along to Claude.